Ten minutes of reading, after which a financial advisor walks into a client review feeling confident: that is the target set for the prep document that one Anthropic skill builds. The document carries an agenda, talking points and action items, and it can serve a quarterly review, an annual review or an ad hoc one. The skill that assembles it is called `pre-meeting`, and it belongs to the Claude for Financial Advisors plugin in the anthropics/claude-for-financial-advisors repository on GitHub.